**Q: I keep seeing "Vibe Prospecting" in the Claude marketplace. What is it, in simple terms?**

Vibe Prospecting is a plugin in the Claude marketplace that brings B2B data into a Claude chat. B2B stands for business-to-business, and here the data concerns companies and professionals. Its marketplace listing sums up the purpose as "Power your chat with B2B data to create lead lists, research companies, personalize your outreach, and more." So the three headline jobs are building lists of leads, looking into companies, and tailoring outreach messages to the people who will receive them. The plugin's marketplace page offers an "Add to Claude" button.